A leak response on a Claude Enterprise MCP tunnel can turn up two problems at once: a connect token got out, and calls are failing because your certificate was revoked. Handle the tokens first. The Owner creates replacements, and the engineer who runs the tunnel stack deploys them. With those in place, the Owner asks the engineer to replace the revoked certificate authority (CA).